**Can I validate each reply and tweak the following request without leaving the Go tool runner?**

Yes to both. The beta tool runner in the Claude API's Go SDK (`BetaToolRunner`) doesn't have to run straight through to the final response. Step it with `NextMessage()`, which advances one message at a time, or iterate with `All()`, and read each message as it arrives. That is the place for inspection or validation logic.

For the second half of your question, the runner has a public field named `Params`, and it lets you adjust the next request. A program can read a message, decide that something should differ, and edit `Params` before the runner takes its next step.